A developer matches Claude settings by the wording shown on the admin screen, keeping a hand-typed list of labels. The list works for one organization and misses entries for another.

Labels are a poor key: in organization settings they can change, and they can differ between organizations. The Compliance API endpoint `GET /v1/compliance/organizations/{organization_id}/settings` identifies a true/false setting by its `name`, such as `analytics_api_enabled`, whose admin label is "Analytics API".

The response has `type` set to `"effective_organization_settings"` and contains `organization_id`, an `api_keys` array and a `settings` array. Entries in `settings` are typed objects such as Boolean, Integer or String. A Boolean entry is a setting whose enforced value is a single true/false flag, and it has `type` `"boolean"`. Her code should branch on `type` and match Boolean entries on `name`.